Turning a plain-text description into a complete Spotify campaign, with ad sets and ads included, is the job of one component in the Spotify Ads API plugin on the Claude marketplace. Natural language is parsed into structured API calls along the way. For safer creation with batch validation, the draft workflow is the preferred route. This component is called build-campaign.